A folder that Claude deletes from SharePoint or OneDrive through the Microsoft 365 connector ends up in the recycle bin along with everything inside it. The same holds for a single file: the deletion isn't permanent. This is the behavior of the write tool that handles file and folder deletion on work or school accounts, `sharepoint_delete_item`, which runs under the `Files.ReadWrite.All` permission.